Output from an Anthropic-run tool normally sits right in the Claude API assistant turn, after the `server_tool_use` call and linked to it by `tool_use_id`. It is absent when a tool run by the application was requested at the same time: the response then stops with `stop_reason: "tool_use"`, and the API runs the server tool once the application sends its results. Each server tool has its own result block type, which for web search is `web_search_tool_result`.